# How to recover workflow run state after a dropped stream

This procedure applies to Claude Managed Agents (beta, header `managed-agents-2026-04-01`). A workflow run is one execution of a program that an agent writes to coordinate many agents, and its phases are the named stages of that run. A reopened event stream delivers only events emitted after it opened, with no replay. Runs also have no listing endpoint, so the session's stored events are the record to rebuild from.

1. List the session's events with a `types` filter, giving one entry per event type. In curl the parameter is `types[]`, and in the CLI it is `--type`.
2. Include the four state events: `workflow_run.created`, `workflow_run.status_running`, `workflow_run.status_idle`, and `workflow_run.status_ended`.
3. Add the two progress events: `workflow_run.phase_started` and `workflow_run.phase_ended`.
4. Take `next_page` from each response and pass it as `page` on the next request. Finish when `next_page` is `null` (`None` in Python) or absent.
5. Derive each run's state from its state events and its progress from its phase events.

Two readings need care. A run with no status event has not started running yet. A run that shows as running might actually be paused, if the pause followed an interrupt.

The same listing helps after you archive a session, even if the connection never dropped. An archive that succeeds ends each open run with `{"type": "stopped"}`, yet the stream omits that run's `workflow_run.status_ended` and the `workflow_run.phase_ended` of any phase still open. Read both from the event list. Deletion offers no equivalent: once a delete succeeds, no `workflow_run` event marks the end of that session's runs.